To feel fast, a deployment assistant restarts a server the moment each streamed command looks complete, without waiting for the rest of the reply. The developer considers this safe because every tool has schema enforcement turned on.

That shortcut is unsafe with strict tool use on the Claude API, where `strict: true` makes Claude's inputs follow a JSON Schema. When streaming, a response's tool calls should run only if two conditions hold: the stream ends with `message_stop`, and the stop reason is `tool_use`. After any other stop, or after an `error` event, the last call might be incomplete. Even a closed block, one that received its `content_block_stop` event, isn't safe to run then.

The assistant should collect the `tool_use` blocks as they stream, wait for the ending, confirm both conditions, and only then restart anything.